# The Claude Tag Admin permission

Claude Tag is Claude working inside a Slack workspace, and most of its administrative controls require the Owner role in the Claude organization. On the Enterprise plan, an Owner can share much of that work through the **Claude Tag Admin** permission, which lets a member administer Claude Tag without being an Owner. The permission belongs to custom roles and appears under **Product controls** in the role editor. An Owner sets it up, and any member whose custom role includes it is called a Claude Tag admin.

The delegated work begins with bundles, which hold credentials, domain entries, repository grants, and plugins. A Claude Tag admin creates and edits bundles, including each of those parts, and attaches them to the organization, a workspace, or a channel.

Workspace and channel settings at `claude.ai/admin-settings/claude-tag` are also open to the admin, for example custom instructions and the default model. The admin can open on-call setup at `claude.ai/oncall` as well.

Three similarly named switches need to be kept apart. A Claude Tag admin can use the **Enable Claude Tag** switch of a workspace or channel to turn Claude on or off there, and the **Respond in all channels** switch on the **Slack** page to do so for every channel. The **Enable Claude Tag in Slack** switch is reserved for Owners.

The other Owner-only actions are the **Allow direct messages** toggle, the restriction toggle that controls who can use Claude, pairing or disconnecting workspaces, channel name patterns and the bundles on them, and the **Channels Claude can search** setting. An admin who can edit bundles in general therefore still needs an Owner for the bundles on a channel name pattern.